**Acceptance criteria: keeping a furniture retailer's Claude features non-promptable**

This specification covers a furniture retailer's site built on Claude Platform. The product owner wants every feature to be a non-promptable offering, a classification that depends on what end customers (shoppers) can do and what they get back.

**AC-1, product pages.** A shopper browses the catalog and reads descriptions written from the retailer's product data. Reason for classification: fixed output. Expense categorization is non-promptable for the same reason, since a submitted transaction receives a category from the developer's own list.

**AC-2, search by description.** A shopper may type something like "a narrow oak desk for a small bedroom." The response consists of matching listings from the retailer's catalog. Reason: limited output. Free wording on the input side is acceptable here, just as travel search stays non-promptable when a traveler describes a trip in their own words and receives hotels or flights from the developer's inventory.

**AC-3, results panel.** The panel shows catalog listings without an unrestricted reply from Claude next to them. A shopping assistant that returns Claude's unrestricted replies alongside the listings is promptable, so a build that adds such a reply fails this criterion even though the listings are still present.

**AC-4, help widget.** The widget answers only from the retailer's help content and declines all other requests. A build in which a shopper can also have it write code or an essay fails, because that version of a support assistant is promptable.

| Criterion | What the shopper receives | Classification when met |
| --- | --- | --- |
| AC-1 | Descriptions from product data | Non-promptable |
| AC-2 and AC-3 | Catalog listings | Non-promptable |
| AC-4 | Answers from help content, or a refusal | Non-promptable |